**Why a Claude Code allowlist rule can stop working after an update**

If macOS endpoint security software starts blocking Claude Code again right after an update, check what the allowlist rule matches. Each new release changes the binary's hash, and its location moves with each version under the native installer, Homebrew, and the VS Code extension, so a rule tied to a file hash or an exact path may no longer apply. The durable alternative identifies the program by its signature values: Team ID `Q6L2SF6YDW` together with signing identifier `com.anthropic.claude-code`.